# Runbook: moving to a new release of the Anthropic Terraform provider

Use these steps when you take a newer version of the Terraform provider that manages Claude Platform resources.

## 1. Confirm that the lock file is committed

Keep the Terraform lock file in version control. With it committed, the timing of an upgrade is your choice: you pick the moment to take a new release.

## 2. Treat a minor release as one that might break something

The provider's version numbers generally follow the conventions of Semantic Versioning 2.0.0. The word "generally" matters here, because some backward-incompatible changes can arrive in a minor version. A small step in the version number is therefore not proof that your configuration will work unchanged.

## 3. Leave time to edit configuration

The provider is in beta. Resource types can change, and so can their arguments, in ways that require you to rewrite parts of your configuration. Make the upgrade a change of its own, and read the output of `terraform plan` before you apply.

## 4. Capture the details of any API error

If the API rejects a request along the way, the provider prints four things:

- the error's message
- the error's type
- the endpoint involved
- the request ID

Copy all four into your upgrade notes.

## 5. Report what you can't resolve

Problems go to the provider's GitHub repository, `anthropics/terraform-provider-anthropic`, at https://github.com/anthropics/terraform-provider-anthropic/issues. Open an issue there and put the request ID in it.